Four to five tools per command, across 8 high-level workflows: that is how LSEG's financial analytics MCP tools are bundled for common financial analysis tasks. The design replaces one-at-a-time tool calls with commands that each chain 4-5 tools and combine them into one cohesive analysis. This packaging is the core of the LSEG Financial Analytics Plugin, found in Anthropic's anthropics/financial-services GitHub repository.